Five seconds is how long a decider has to deliver each verdict. Past that point the client has already been answered 503, marked `X-Deny-Reason: decider_unavailable`, and a tardy verdict for the same request id changes nothing because it is discarded. Old ids do not linger either: any id more than 4096 below the newest is forgotten, with late messages for it thrown away. There is one timer, and it belongs to srt-proxy, the HTTP proxy in Anthropic's Sandbox Runtime that consults this external decider process.